A plant controller wants to check the figures a morning run saved, and she also wants to know what would have been saved on a day when publishing was unavailable. The Claude for Manufacturing plugin's live-dashboard rules cover both needs with one requirement: every run shows its records in the reply, stored or not.

That lets her verify the numbers, and it means a fallback run, one that delivers the page in the conversation without updating the dashboard, still says what would have been written. The format is fixed. Records appear as the summary table defined in the plugin's `replies.md`, and the table shows the key and `data_complete` by those names. The skill never prints them as a raw YAML block.